A developer who would only release a revised Claude API prompt for a gain of 8 points or more has 20 points left between the baseline score and the ceiling. Their pass/fail eval carries about ±14 points of noise. The room to improve is wide enough, but the 8-point gain is smaller than the noise, and exceeding just one of those two figures is enough to make the eval unfit for the decision. The quantities set side by side are the smallest shippable improvement, the headroom and the noise floor.